The roster limit in Claude Managed Agents (beta) is 20 unique agents, counted in the coordinator's `subagents.predefined_agents` list. It restricts how many distinct agents the coordinator, the delegating agent, can have listed, not how often each is used: multiple copies of any member may be spawned. A separate limit bounds those copies, since a session holds at most 25 child threads, idle ones included, and a long session that needs more can archive finished threads.